For source-backed global intelligence inside Claude, the Claude marketplace lists a plugin whose data comes from a dedicated MCP server of the same name. That plugin is World Monitor, and the server it draws on is the World Monitor MCP server. The description of its output as source-backed is the claim made by the plugin's own marketplace listing on claude.com.